The on-call developer at a ferry operator wants the log to say what went wrong whenever one of the route guides, requested from Claude in bulk, fails. At present the Rust worker skips such entries silently.

The worker uses the Message Batches API, and in the Anthropic Rust SDK a failed request appears as `MessageBatchResult::Errored(result)`. Its `error` field converts to an `anthropic::ErrorEvent`, whose `kind()` gives the error kind. This arm goes in the match on `line.result` for each result line:

```rust
MessageBatchResult::Errored(result) => {
    eprintln!("[{id}] {:?}", anthropic::ErrorEvent::from(&result.error).kind());
}
```

The `id` variable comes from `line.custom_id`, the identifier given to the request, so each log entry names the route alongside its error kind. This arm covers errored requests only. Canceled or expired requests need a further arm, such as `other => eprintln!("[{id}] {}", other.kind())`.